Error `AADSTS9010010` during sign-in to a managed MCP server in Claude Desktop on 3P comes from Entra ID, which returns it when the URL it was sent is not an Application ID URI in the tenant. That URL is the one the MCP server publishes. Unless the `managedMcpServers` entry changes the default, the app passes it along so the token is bound to that server, and it travels as the OAuth `resource` parameter.